**The `roles` array on a group holds IDs only**

`roles` on a Claude Compliance API group record is an array of the role IDs assigned to that group:

```json
"roles": ["rbac_role_01N2pQrS8tUvWxYz5AbCdEfGh"]
```

Those strings match the `id` field on records from List Compliance Roles (`GET /v1/compliance/organizations/{org_uuid}/roles`). The role record with the same `id` supplies the role's `name` and `description`. For the ID above, the name is "Compliance Reviewer" and the description is "Read-only access to chat and project content for legal review."